A small software company has grown by acquisition, and its support lead, Priya, now oversees two teams. One answers customers in Zendesk and the other in Intercom. She wants Claude to help with the incoming queue without first moving everyone onto a single help desk.

The Claude marketplace lists a plugin for this called Zapier for Customer Support, at claude.com/marketplace/plugins/zapier-for-customer-support. Its purpose is working the support queue, and it names five help desk tools: Zendesk, Freshdesk, Help Scout, Intercom and Front. Both of Priya's teams use tools on that list. The plugin works through Zapier, and its listed tasks include finding tickets, reading their history and drafting replies that a support agent approves.